Stream Session Thread Events is the Claude API operation that streams the events of a session thread, and it is documented in the beta sessions reference. The request uses GET, and its path ends in `stream`:

```
GET /v1/sessions/{session_id}/threads/{thread_id}/stream
```

Here `{session_id}` is replaced with the ID of the session and `{thread_id}` with the ID of the thread whose events are to be streamed. It is a separate endpoint from List Session Thread Events, whose path ends in `events`.